**`repository_renamed`, `repository_not_available`, and former GitHub names**

`repository_renamed` comes back with status `400` when a Claude Tag Bundle repository update uses the old name of a renamed repository. A repository transferred to another connected GitHub organization can produce it as well. `repository_not_available` is the error for the former `owner/*` entry of a renamed GitHub organization. Refusal isn't guaranteed: exceptions exist when something else has taken the name, and an accepted former name can grant access to a different repository. Both errors belong to the Claude Tag API, a beta for Claude Enterprise organizations only.